Helen, a chief legal officer, has to brief leadership on a new regulation. They will ask what is urgent, what can wait, what is already fine and what the company has chosen to leave alone.

The remediation plan from the reg-gap-analysis skill, in the privacy-legal plugin of Anthropic's claude-for-legal repository, follows that shape. It states the effective date and when enforcement begins, then has four parts. "Must-do before enforcement" and "Should-do (lower risk, not blocking)" each use this table:

```markdown
| Gap | Fix | Owner | Due | Status |
|---|---|---|---|---|
```

"Already compliant" lists requirements with no gap, useful for the "we're mostly fine" message. "Accepted gaps" gives the documented rationale and who accepted the risk. The plan is prefixed with the work-product header from the `## Outputs` section of the plugin's CLAUDE.md config, which differs by user role.